Usage frequency per user doubled within months of an upgrade at a platform for in-house legal teams, and a drafting feature once called "fairly useless" became the one used most. Anthropic's customer case study reports both outcomes for Wordsmith. The upgrade in question was Wordsmith's implementation of Claude, which the company placed at the core of its drafting engine.